**Q: We upgraded from Claude Haiku 4.5 to Claude Haiku 5.5 and pass history back the same way, yet reasoning from finished tool calls now seems to linger. Why?**

The two models have different defaults. Once a tool use cycle is complete and a new `user` turn arrives, the cycle's thinking block no longer has to stay in context. On Claude Haiku 4.5, which strips previous thinking blocks, the Claude API drops it automatically when you pass it back. Claude Haiku 5.5 keeps previous thinking blocks, so the block remains, counts toward the context window and is billed as input in later requests.

Claude Opus 4.5 and later Opus models and Claude Sonnet 4.6 and later Sonnet models also keep them. To remove the block on these models, use thinking block clearing, a context editing strategy.